An intern at a craft brewery group has two weeks to demonstrate a tool that condenses distribution agreements for the company's lawyer. She has sketched her own pipeline on paper but would like to compare it with a worked implementation before committing to a design.

The Claude Cookbook has one. Its summarization recipe shows an example implementation of legal summarization using Claude, and it is available at https://platform.claude.com/cookbook/capabilities-summarization-guide.

Her project fits the use case, which covers the review of contracts, litigation prep and regulatory work. Distribution agreements fall under contract review. She reads through the recipe, then does the preparation specific to the brewery: asking the lawyer which details each summary should extract, and agreeing on success criteria, such as factual correctness and conciseness, for judging what Claude produces.